**Was there ever a switch to turn off interleaved thinking in Claude Code? And why did my Bedrock setup name a different Sonnet than my coworker's Console login back in May 2025?**

Both trace to Claude Code 1.0.1, released on May 22, 2025. That version added `DISABLE_INTERLEAVED_THINKING`, which gave users the option to opt out of interleaved thinking.

The same release changed model references so that they showed provider-specific names. In 1.0.1, Claude Code displayed Sonnet 3.7 for Bedrock and Sonnet 4 for Console, which matches the difference between you and your coworker. Version 1.0.1 also updated documentation links and the descriptions of the OAuth process.